**Shortest complete Ruby program that sends Claude a prompt and prints the answer?**

With the Anthropic SDK for Ruby (the `anthropic` gem, Ruby 3.2.0 or later), create a client, call `messages.create` on it, and read `content` from the object that comes back:

```ruby
require "bundler/setup"
require "anthropic"

anthropic = Anthropic::Client.new(
  api_key: ENV["ANTHROPIC_API_KEY"] # This is the default and can be omitted
)

message = anthropic.messages.create(
  max_tokens: 1024,
  messages: [{role: "user", content: "Hello, Claude"}],
  model: Anthropic::Model::CLAUDE_OPUS_5_6
)

puts(message.content)
```

The call takes three keyword arguments here: `max_tokens`, set to 1024; `messages`, holding the user's text; and `model`, which selects the Claude model through a constant. Claude's reply is in `message.content`, and `puts` prints it.